# Idle engines in Claude Desktop SSH remote sessions

An idle engine is the Claude Code process that remains on the SSH host after a turn. It keeps any credential that Claude Desktop passed to it until one of these occurs:

- The session is archived, deleted or automatically deleted, with Claude Desktop connected to the host.
- Claude Desktop ends it to start a fresh engine, or after some configuration changes.
- Claude Desktop replaces the host's remote server.
- The host restarts.
- The time limit without a connection from Claude Desktop passes.
- Someone ends the engine's process on the host.